The PlanetScale connector for Claude includes seven tools for listing and retrieving a user's PlanetScale resources. Three of them list things, and four retrieve an organization, a database, a branch or a branch's schema:

```
planetscale_list_organizations
planetscale_list_databases
planetscale_list_branches
planetscale_get_organization
planetscale_get_database
planetscale_get_branch
planetscale_get_branch_schema
```

Organizations, databases and branches each have both a list tool and a get tool, while schema has a get tool tied to a branch.